An engineering manager has spent months trying to get software to work through big datasets without someone guiding each step, and the results differ from run to run. He wonders whether well-resourced firms ever hit the same wall. One did. According to Anthropic's case study of the global trading firm Jane Street, its developers struggled for years to build AI agents able to complete research tasks on their own across large datasets. The case study calls the early attempts frustrating and inconsistent. It attributes the eventual change to models becoming more capable and reliable, and it points to Jane Street's adoption of Claude 3.7 Sonnet as the moment of a step-change in how the agents handled long, multi-step tasks.